**A 400 error after moving extended thinking code to a newer Claude model**

Extended thinking code for Amazon Bedrock can start returning a 400 error when it is pointed at Claude Opus 4.7 or a later model, including Claude Opus 5 and Claude Sonnet 5. These models reject the manual thinking configuration, shown here in Python:

```python
additional_model_fields["thinking"] = {
    "type": "enabled",
    "budget_tokens": thinking_budget
}
```

The same configuration is deprecated on Claude Opus 4.6 and Claude Sonnet 4.6. The replacement is `thinking.type: "adaptive"`, paired with the effort parameter to guide how much Claude thinks.